# Claude Tag in channels shared across Enterprise Grid workspaces

Inside a Slack Enterprise Grid, one channel can be shared across several workspaces. How Claude Tag behaves there depends on which Claude organization each workspace is connected to, a connection known as pairing.

**Every workspace belongs to one Claude organization.** With **Respond in all channels** on, Claude replies, drawing only on the access and settings of the organization's **Slack** page (under **Claude's access > Channels > Slack**). Bundles, instructions, and memory set on a workspace or on the channel itself don't reach it. Claude explains these limits in a notice in the thread, though not on every reply. Where guest access is at its default **Restrict**, the guest check still runs first and can refuse the reply. With **Respond in all channels** off, a mention can get a notice that Claude is off instead of an answer, even if the workspace's or channel's own enable switch is on.

**The workspaces belong to different Claude organizations.** Each organization has its own settings and plan, and Claude won't reply. It posts a refusal message instead.

Neither of these two cases has a per-channel override.

**One workspace is paired to your organization and another is paired to none.** Claude can reply when two conditions hold: the app is installed for the entire Slack organization, and the enable switch at the top of the **General** tab on your **Slack** page is on. Access and settings again come from the **Slack** page, and your organization is billed for the work. The guest check at **Restrict** and a check of the sender's workspaces can still stop a particular request.